# The Six Stages of Hiring in the HR Plugin's `recruiting-pipeline` Skill

Anthropic's GitHub repository anthropics/knowledge-work-plugins contains a human-resources (HR) plugin, and one of that plugin's skills is called `recruiting-pipeline`. In this plugin, a skill is domain knowledge that Claude uses automatically when it is relevant. This one directs Claude to help track and manage the recruiting pipeline from sourcing through offer acceptance.

The skill divides that span into six ordered stages: Sourced, Screen, Interview, Debrief, Offer and Accepted. Each stage has a short description and one or more key actions.

**Sourced and Screen** come first. A candidate counts as Sourced once they have been identified and someone has reached out to them, and the key action at that point is personalized outreach. The Screen that follows is a phone or video conversation whose purpose is to evaluate basic fit.

**Interview and Debrief** form the middle of the process. Interview covers on-site or panel interviews, and the skill names structured evaluation as its key action. Debrief is where the team makes its decision, and the work there is to calibrate feedback.

**Offer and Accepted** close the pipeline. During Offer, the offer is extended, with two key actions listed: the compensation package ("comp package" in the skill's wording) and negotiation. Accepted means the candidate has accepted the offer. Its key action is the transition to onboarding.